**Will a stricter data setting make security sign-offs expire sooner?**

While comparing her company's Anthropic data-handling options, a developer of a warehouse barcode-scanning app wonders whether she must re-enter the team's security sign-offs more often under one option than another.

Those sign-offs are Security posture attestations, made on the Security posture page in claude.ai to record how the organization stands on a security control. Each is stored as fields (such as the control, value and time) plus a comment, the written answer saved with it.

Anthropic stores attestations under customer-managed encryption keys (CMEK), under zero data retention (ZDR) for Claude Code, and on a HIPAA-ready Enterprise plan. None of the three shortens the storage period of the fields or of a saved comment, so storage time gives her no reason to change her schedule. One difference remains: a HIPAA-ready Enterprise plan usually cannot save comments.